**Q: I saw Teamtailor in the Claude marketplace. What is it, and does it need a separate login with its own access rights?**

Teamtailor is a plugin listed in the Claude marketplace that lets you chat with your Teamtailor recruitment data from inside Claude. The data it covers includes jobs, candidates, pipelines and todos. According to its listing, the plugin works with your existing Teamtailor account, so it connects to the account you already have. The listing also says that it respects your user's permissions, which means the permissions attached to your Teamtailor user still apply when you reach that data through a conversation with Claude.